**How usage credit auto-reload changes are logged in the Claude Compliance API**

Switching prepaid usage credit auto-reload on, switching it off, or editing its settings each produces a distinct record in the activities listed by `GET /v1/compliance/activities`. No reload amounts are included: the fields are limited to `type`, `actor`, `id`, `created_at`, `organization_id` and `organization_uuid`. Turning it on is logged as `prepaid_extra_usage_auto_reload_enabled`, turning it off as `prepaid_extra_usage_auto_reload_disabled`, and a settings change as `prepaid_extra_usage_auto_reload_settings_updated`.